**When should an MCP server stop instead of acting?**

A server has asked the user to confirm a deletion, and the user refuses to respond, dismisses the prompt, or replies with a no. In each of these outcomes the deletion should not happen. This is the rule for elicitation, the Model Context Protocol (MCP) feature through which servers request user input mid-request, in protocol version `2026-07-28`. An explicit refusal maps to the `decline` action and a dismissal to the `cancel` action, and a negative answer gets the same treatment as those two: the MCP server doesn't perform the action.